A Conditional Access policy in a Microsoft Entra tenant can stop a user at the moment they try to connect Microsoft 365 to Claude. In that case Claude's Microsoft 365 connector reports "Authorization with the MCP server failed" together with a reference code beginning with `ofid_`. That code is worth sending to Anthropic Support, who can look it up. Other connectors can also produce `ofid_` codes, and seeing one there isn't by itself evidence of a Conditional Access block.